**Q: A classification from privacy-legal's use-case-triage holds wherever the data subjects live, doesn't it?**

No. The use-case-triage skill in the privacy-legal plugin, part of Anthropic's anthropics/claude-for-legal repository, assumes the jurisdictional scope specified in your configuration. It warns that if the processing activity, the controller or the affected data subjects fall under a different jurisdiction, the classification may not apply as written. The skill's stated reason is that privacy rules, assessment triggers and lawful bases vary materially by jurisdiction, and it contrasts GDPR, state consumer privacy laws and sectoral rules as examples of that variation.